A customer going quiet is never grounds for closing a quote inquiry in the Claude for Manufacturing plugin. The unanswered inquiry is flagged as stale, and that status does not cancel, decline or close anything. Costing, cycle times and machine hours are handled by quote-build, so the intake stage goes no further than its registers of missing and ambiguous items, its customer questions and its bid/no-bid recommendation. Both limits are set by the customer-inquiry-intake skill.